To keep requests small, the Python backend of a stock-portfolio assistant drops content blocks it considers useless before sending Claude's turn back with tool results. Blocks with empty text get discarded, and so does any type the filter doesn't recognize.

With tool use on the Claude API, every `thinking` and `redacted_thinking` block from the assistant turn must go back exactly as received. That includes blocks whose `thinking` field is empty. A filter that works by type has to keep both types; otherwise the request can get a 400 `invalid_request_error` saying those blocks cannot be modified.

The fix puts that check ahead of the app's own filter, here called `app_filter`:

```python
def keep(block):
    if block.type in ("thinking", "redacted_thinking"):
        return True
    return app_filter(block)

resend = [block for block in message.content if keep(block)]
```